Replit appears as a plugin in the Claude marketplace under the tagline "Turn ideas into apps and websites instantly". The plugin is Replit's MCP server, where MCP stands for Model Context Protocol, a way of connecting outside tools to Claude. According to the listing, the server lets users create, update, and manage full-stack web and mobile applications directly from Claude. Instructions are given in natural language, so a user describes the application or the change in ordinary words.